**If my request hook crashes or hangs, the self-hosted Agent Proxy just skips it and lets Anthropic's check decide, right?**

No. The request doesn't fall back to Anthropic's check. The self-hosted Agent Proxy answers 503 whenever the hook, the executable named `request`, fails to give a valid answer. That covers four cases:

- It exits with a code other than 0 (pass), 2 (block), or 3 (respond).
- It's ended by a signal.
- It exits 3 without writing any output.
- It doesn't exit within the timeout.

When the timeout is reached, the proxy kills the hook's process group. A broken or hung hook therefore shows up to the session as a 503.